**Q: The Enterprise Admin Console won't save my `Authorization` header in `otlpHeaders` for Claude Desktop on 3P, yet a colleague says it works through MDM. Is the console broken?**

The console is behaving as designed: it refuses to save a credential that it recognizes in `otlpHeaders`, and an `Authorization` header is one example.

Your colleague is also right, with a catch. If a credential is set in `otlpHeaders` from an MDM profile, the local configuration file, or your own bootstrap server, Claude Desktop on third-party (3P) does send it to the telemetry collector. But the app treats that key as routing settings and doesn't encrypt its value on the device.

Use a key meant for credentials instead: `otlpHeadersHelper`, the full path of a script that prints the headers as JSON, or `otlpAuthMode` set to `inference-credential` for a collector you operate.